Take an application whose measured Claude API spend includes $800 of standard-tier traffic from a nightly summarization job that nobody watches and $1,200 of live chat. Only the nightly job can wait, so only its $800 counts, and half of it, $400, is the most that moving work to batch processing could save. The chat spend contributes nothing. That figure, 50% of standard-tier spend with no one waiting, is the batch ceiling, provided the platform supports batching and current pricing confirms the discount.